After acquiring a small mapping startup, a trucking logistics firm wants Claude to work on the startup's route-planning code from Slack. An engineer plans to paste the repository's name into the list that Claude already uses and call it done.

The name alone isn't enough. A Claude Tag Bundle lists the GitHub repositories that Claude can use wherever the Bundle is attached in Slack, but Claude gets to the code through its GitHub App, which is installed in a connected GitHub organization. That installation decides which repositories the App reaches.

The engineer therefore confirms two things first: the route-planning repository sits in a connected GitHub organization, and the GitHub App reaches it there. Every repository added to a Bundle must meet both conditions. The addition can then go through claude.ai or through the Claude Tag API, a beta available only to Claude Enterprise organizations.